Slack channels contain informal brand discussions, decisions and evolving brand voice patterns, according to the search strategies of Tribe AI's Brand Voice plugin. The discover-brand skill looks for channels such as #brand, #marketing, #brand-voice, #style-guide and #creative, and it checks channel topics and descriptions for brand-related content. It also searches messages for terms including "brand voice" and "brand update".